The SDK Upgrade Workflow of the partner-built Zoom plugin (anthropics/knowledge-work-plugins) opens with a step called "Scope the upgrade lane". A lane is one exact combination of product and platform, and it has to be confirmed before any releases are collected. The workflow says not to mix lanes. Its example is that Meeting SDK Web and Meeting SDK iOS must be treated separately.